**Comparison: three skills in the Google Ads Optimizer plugin**

Automations.app's Google Ads Optimizer, a plugin in the Claude marketplace, has separate skills for spending, for ads and for tests. The table sets three of them side by side, following the plugin's listing.

| Skill | What it does | What it covers |
|---|---|---|
| `google-ads-budget-bidding` | Reviews | Budget pacing, impression share, bid strategies, target CPA or target ROAS, reallocation options |
| `google-ads-creative-landing-pages` | Reviews, drafts, diagnoses | Search ad relevance, responsive search ad concepts, post-click friction |
| `google-ads-experiments` | Designs or interprets | Test split, decision threshold, guardrails, conversion lag |

The budget skill is described as a review. Its bid targets are CPA, which stands for cost per action, or ROAS, which stands for return on ad spend, and it examines options for reallocation as well.

The creative skill pairs each of its three actions with a different object. Google Ads Search ad relevance is reviewed, responsive search ad concepts are drafted, and friction that occurs after the click is diagnosed. It therefore deals with both the ad and what follows the click.

The experiments skill can be used at two moments. Before a Google Ads experiment it handles the design, and once an experiment has results it handles the interpretation. The listing names test split, decision threshold, guardrails and conversion lag as matters that it includes.